**`zIndex` in the Zoom Layers API**

`zIndex` is the stacking-order parameter in the Zoom Apps SDK Layers API, and an element with a higher value renders on top. Participants, images and webviews all occupy one shared z-index space, so they can overlap one another. The Layers API reference in the Zoom plugin (anthropics/knowledge-work-plugins) lays out three levels, with background images at the bottom and WebViews and interactive overlays at the top:

```
zIndex: 2+  ─  WebViews, interactive overlays (top)
zIndex: 1   ─  Participant videos
zIndex: 0   ─  Background images (bottom)
```